One next move per person is what a job seeker gets after their LinkedIn connections export has been matched against the companies they are pursuing. The aim is to identify people able to help with the job search and to make use of those connections. Within the Recruiter BFF plugin for Claude, the skill that does this matching is called contacts.